A freelance developer named Tomás is writing a setup script for a client, a regional bakery chain. The script has to register a new skill and then show everything that is registered, and Tomás assumed he would need two different URLs.

He needs only one path. In the Claude API's beta Skills API, creating and listing skills share `/v1/skills`, and the HTTP method decides which operation happens. A POST request to that path is Create Skill. A GET request to the same path is List Skills.

```
POST /v1/skills    (Create Skill)
GET  /v1/skills    (List Skills)
```

Tomás can therefore store `/v1/skills` once in his script, send POST when he adds the bakery's skill, and send GET afterward to see the list. Neither call carries a skill ID in its path.